The materiality call closes the post-send checklist that `/demand-draft` writes in Anthropic's litigation-legal plugin. It records the heuristic's result, the reason, and the user's own decision:

```markdown
**Heuristic says:** [material / immaterial]
**Reason:** [demand type / exposure / counterparty type]
**Your call:** [material → create matter] [immaterial → demand-letters record only]
```

A material demand goes to `/litigation-legal:matter-intake` with `source: demand-letter` pre-populated from the demand's intake. An immaterial one remains a demand-letters record only.